**Message threads and reports by dimension in PHP**

PHP code that still calls the older usage and cost reports is using reports that the Anthropic PHP SDK has labeled legacy since 2026-10-23, when reports by dimension were added. Support for message threads became available on that date too. The release that delivered both changes was version 1.2.0.